**Q: Do I really have to add people to a Claude Security Project one by one? We have a shared library that everybody depends on.**

You don't have to. A Claude Security Project can be shared with your whole organization, in addition to the option of giving individual members a role. The per-person route is the Share button in the Project, where you assign specific members Full, Triage, or View. For a library that every team uses, organization-wide sharing saves you from naming each person. A Project is the unit of access control and billing, and it holds up to eight repositories. Each person who uses Claude Security still needs a seat that includes Claude Code, and the feature is a beta for Claude Enterprise accounts.